A dashboard built with Claude in the International Rescue Committee's (IRC) Burkina Faso pilot surfaced a spike in the health data, according to Kristy Crabtree, the IRC's Global Lead of Technology for Programs. The health team saw the visualization quickly and spoke with frontline workers. Those workers had already changed how they communicate with youth in health facilities about prevention of and response to sexually transmitted infections (STIs). Crabtree said the spike was not a cause for alarm: the team confirmed that the modified outreach approach was working, and more young people were coming in to seek services.